**When a Claude Code mod's drawing errors and the usual content shows**

A bad value in a Claude Code mod's `ui.render` hook can raise an error during drawing, which leaves the render site (the interface location the hook draws at) showing Claude Code's normal content. The value may sit in the tree the hook returned or in the `props` it handed to `next`. Claude Code reports this in a line like `first-mod: ui.render (ToolUse) threw while drawn: <error>; the engine drew its own`, where `ToolUse` is the site. Use the error text to locate the offending value, then fix it in the hook.